Hannah owns a six-person agency that handles both press relations and campaign work for clients. Before adding another tool for tracking online talk about brands, she wants to know whether it was built for people in roles like those on her team.

The Brand24 app for Claude names its intended users directly: marketers, PR specialists, agencies and analysts. Hannah's firm falls within that list as an agency, and so do her staff who do marketing or PR work. According to the app's listing in the Claude marketplace, it "helps you turn online conversations into actionable insights in seconds." That statement about speed is the listing's own claim. In practice, a team member asks Claude a question about a brand, a competitor or a campaign, and the answer is based on the user's Brand24 data.